**One `issuer_url` for all customers: rules for the issuer entry**

An `issuer_url` that a provider uses for all its customers leaves `roles` as the only thing keeping outsiders out of a self-hosted Claude Managed Agents server. In that `auth.issuers` entry:

* Point `groups_claim` at a claim whose values only your own callers hold.
* List every such value in quotes as a `group`, without `*` or `?`.
* Delete all other `roles` entries.
* Leave `default_role` unset.

One exception applies. If your own authorization service replaces the built-in roles, the server doesn't read `roles`, and that service must refuse outsiders.